**Official computer use sample: where is it, and how is it isolated?**

Look in the `anthropics/claude-quickstarts` repository on GitHub, under the `computer-use-demo` directory:

```
https://github.com/anthropics/claude-quickstarts/tree/main/computer-use-demo
```

This is Anthropic's reference implementation for Claude computer use, and it's a complete working example that covers the environment, the tools, the agent loop and a web interface.

Isolation comes from Docker. The reference implementation runs the whole environment inside a Docker container for security, so the desktop that Claude's mouse and keyboard actions affect is the one in the container. Port mappings on that container let a person view the environment and interact with it.